**Q: I'm new to this and there are a lot of vertical plugins in Claude for Financial Services. Which should I install first?**

Start with financial-analysis, the core vertical plugin in Anthropic's anthropics/financial-services repository. It carries two things. The first is the shared modeling skills: comps (comparable company analysis), DCF valuation, LBO (leveraged buyout) models, 3-statement models, deck QC and Excel audit. The second is all the data connectors, the MCP servers that link Claude to data providers and that the other plugins share.

In Claude Code, the installation looks like this:

```bash
claude plugin marketplace add anthropics/financial-services
claude plugin install financial-analysis@claude-for-financial-services
```

After that, add further vertical plugins for the workflows you need, for example investment-banking or equity-research.